Deletion and version-protection behavior doesn't change when the familiar prefixes of an Enterprise Frontier Safeguards (EFS, beta) customer-owned Amazon S3 bucket sit one level down. Delete markers and lifecycle cleanup work the same way, `slab-manifest/` objects still build up, `media/` can still keep leftovers, and `slab/` versions keep their protection. This holds for any bucket that places those prefixes under `safeguards-data/`.